Geologists at a quarry operator ask a staff-only Claude tool about drilling logs. Its developer hears that one Anthropic application can waive retention for newer models and expects it to switch retention off for his organization.

What he heard about is the data retention exemption, which the Enterprise Frontier Safeguards (EFS, in beta) application covers on Claude Platform. It lets an organization that already has Legacy zero data retention (Legacy ZDR) use supported Covered Models, the models that require data retention, under Legacy ZDR. It never turns Legacy ZDR on, so his first check is whether the organization has it today.

Two more limits apply. Only internal-use organizations without HIPAA readiness turned on are covered. An exemption that comes from the EFS application also leaves out Cyber Verification Program requests.